**Q: I had a Claude Code self-hosted runner registering directly with Anthropic and want it back behind the Agent Proxy. If I delete the setting, does the running runner switch over right away?**

It doesn't. Going back takes two steps: remove whichever flag or environment variable you set, and then replace the runner. That setting might be the `--no-agent-proxy-session-tokens` flag, `SELF_HOSTED_RUNNER_NO_AGENT_PROXY_SESSION_TOKENS`, or `SELF_HOSTED_RUNNER_SKIP_AGENT_PROXY_CHECK`. The replacement, given the self-hosted Agent Proxy's address, registers through the proxy by default. The old runner is the one to watch: until it exits, it keeps its tokens that also work without the proxy, so removing the setting alone doesn't take those tokens away from it.